**Setup made a second user profile: which one do I use?**

*So here's my situation. We already had a user profile approved for our whole application under Enterprise Frontier Safeguards. I went through setup again on Claude Platform and now there's another profile. I'd guess the newest one replaces the old one, so should I switch IDs?*

Stay with the approved one. The whole-application path of Enterprise Frontier Safeguards (EFS) needs one user profile that is approved for your whole application. When you have a profile with that approval already, you keep using it, even if setup creates another. Continue sending the approved profile's ID in the `anthropic-user-profile-id` header on each request through your workspace with EFS on.